**Q: We alert on external key problems. I figured we'd only ever get a failure webhook and would have to clear the alert by hand. True?**

Not true, because a recovery event exists too. The Claude API's beta webhooks send `external_key.failed` for an external key that stopped working and `external_key.recovered` for a key that works again. Both events carry `external_key_id`, an ID of the form `ekey_...`, plus `organization_id` and a deprecated `id`. You can key your alert on `external_key_id`.

This Python sketch assumes `event` is the parsed JSON payload:

```python
failing_keys = set()

def handle(event):
    data = event["data"]
    if data["type"] == "external_key.failed":
        failing_keys.add(data["external_key_id"])
    elif data["type"] == "external_key.recovered":
        failing_keys.discard(data["external_key_id"])
```